**Why Chat and Cowork may run commands or fetch pages without a prompt**

In Claude for Government, Chat and Cowork do not ask before fetching a page or running a shell command when the matching approval settings are turned off. Chat's shell commands started behaving this way with Claude Desktop 2.110.0. The two settings involved sit on the Config page and are named **Require approval for each fetch** and **Require approval for each command**. Their help text was revised in release 2026.09.22.1 to spell out this behavior.